Some product links open and others don't for a home-renovation app's agent. Spec sheets found by searching the web load fine, while links returned by a supplier's MCP server or printed by a shell script fail.

Claude Managed Agents (beta) lets `web_fetch` open only URLs that already appeared in the session, and among tool results only some sources count:

| Where the URL appears | Can be opened |
| --- | --- |
| Address of a web search result | Yes |
| Shown in full in the text of a page `web_fetch` returned earlier, not a PDF | Yes |
| Result of a custom tool that Claude called directly | Yes, unless marked `is_error: true` |
| MCP tool result | No |
| Output of `bash` or other sandbox tools | No |
| Claude's own output | No |

A custom tool is one your application runs. For the supplier's links, the app can send the URL in a user message.